A developer writing an MCP client for a clinic's appointment-booking agent needs to know what arrives when a booking changes, and what has to be saved so the program can carry on later from the same place.

In MCP Events, the Model Context Protocol's Beta extension for upstream events, each event is delivered as an occurrence with five fields:

```
{eventId, name, timestamp, data, cursor}
```

`eventId` is stable for an upstream event, so duplicates within a subscription can be discarded. `name` is the event type, `timestamp` gives its time, and `data` is the payload described by the event type's `payloadSchema`. `cursor` is an opaque, server-defined position in the event stream. The client stores the cursor after each delivery, and that stored value is what it resubscribes with after a disconnect or restart. For an event type with no addressable history, the server returns `cursor: null`.